The Description spectrum, in Anthropic's AI fluency research, is the range of options available for shaping what Claude gives you. It is organized by durability, meaning how long a feature affects your interactions with Claude. At the basic end, shaping happens in the moment and affects one response: you iterate, add context or upload a file. At the advanced end, shaping happens in configuration and affects every response that follows: you set up a Project, write a CLAUDE.md or schedule a workflow.